Suppose a request moves from Claude Opus 4.6 to Claude Opus 4.7 or Claude Opus 4.8 with its thinking budget intact. The Messages API answers with a 400 error, because the two newer models reject `thinking` type `"enabled"`. Deleting the field clears that error but leaves the model with thinking off, which is also what `"disabled"` does. The only route to thinking on Opus 4.7 and Opus 4.8 is adaptive thinking, requested as `thinking: {"type": "adaptive"}`.